Single sign-on for Claude for Government has a required starting point. A person must begin signing in from a Claude app, such as Claude Desktop, or from the Claude for Government web portal. The app or portal then redirects that person to the agency's identity provider to complete the sign-in.